Nightly imports at a textbook distributor began hitting 429 Too Many Requests once a fourth job was added, though each job stays well under 600 calls a minute by itself.

The jobs are spending the same allowance. All `/v1/compliance/*` endpoints of the Compliance API share a rate limit of 600 requests per minute for each parent organization, the top-level container of a Claude Enterprise tenant. For a standalone Claude Console organization, one with no parent, the limit applies to each organization.

A single limiter across all four jobs keeps the total at or under 600. The session jobs differ in one respect. Local session endpoints, which return transcripts from users' machines, count only against the shared limit. Remote session endpoints carry a second request budget on top of it, so the remote job must respect both.